IP allowlisting (beta) guards a Claude organization against two kinds of stolen credentials. The first is a leaked API key: covered requests are accepted only from specific IP ranges, so an attacker finds the key much harder to use. The second is a stolen user sign-in, which a Claude Enterprise organization's own allowlist makes much harder to exploit in the same way. The feature can prevent data leaks and lower the likelihood of charges for abusive use.